**Planning conversation: a software company reviews new Claude Platform options**

*A product lead and an engineer go over releases from December 16 and 17, 2026.*

**Lead:** Our users keep asking to skip a separate account. Did Claude Platform ship anything for that?

**Engineer:** Signing in with Claude launched in beta on December 16. It lets our users sign up or sign in with their Claude account from a connector, an app, or a website, so our web app qualifies.

**Lead:** Do we have to apply first?

**Engineer:** No access request was needed to create the sign-in app in the Claude Console. We can try it with as many as 10 test users, and then we publish it for review.

**Lead:** I also saw Enterprise Frontier Safeguards. Can we pass that on to our customers?

**Engineer:** Only under conditions. On December 17, offering Enterprise Frontier Safeguards (EFS) opened in beta, and it was limited to approved companies and their own eligible customers. We would need approval, each customer would have to be eligible, and we'd check which platforms EFS is available on.

**Lead:** Our backend is Rust, and we deploy on more than one cloud. Is that a problem?

**Engineer:** The Claude Rust SDK entered public beta on December 16. Besides the Claude API, it works with Microsoft Foundry, Amazon Bedrock, Claude Platform on AWS, and both the Anthropic managed and Google managed versions of Claude Models on Google Cloud.

**Lead:** How does it authenticate?

**Engineer:** There are three ways: an API key, Workload Identity Federation, or an `ant` CLI profile. I'd read each release before we adopt it, since minor releases can break things until version 1.0.